Someone who records working hours in Toggl Track and wants to start a timer, stop it, log hours or get a weekly summary through Claude can find a plugin for this in the Claude marketplace. Its job is to track time and pull reports from Toggl Track, and it is listed under the name Toggl Time Tracker.